A subtask can get faster under a different model while the complete task gets no better, so a measurement of the subtask alone can mislead. For a Claude API agent that hands pieces of work to separate concurrent requests, the numbers to compare are the whole task's seconds, its quality and its cost. That is how to judge the choice of subagent model and effort, a decision made apart from the main agent's settings and matched to what each subtask demands.